**Handoff message: alerts for our quickstart deployment of self-hosted Claude Managed Agents**

You're taking over the trial deployment, so here is the state of the email work.

We got self-hosted Claude Managed Agents by asking our Anthropic account team, which is how access is requested. The stack uses the quickstart's mock sign-in provider, which means that the settings file to edit is `compose.config.oidc.yaml`.

Please leave risk detection off until mail is working. Risk detection sends email in two cases: when its daily check finds new high-risk sessions, and when it pauses an agent. Email is a one-time setup on the server that points it at an SMTP server, and that setup comes first.

These are the settings that I planned to add:

```yaml
mail:
  host: smtp.example.com
  from: cma-server@example.com
  recipients:
    - alerts@example.com
    - oncall@example.com
  username: mailer
console:
  url: https://cma.example.com
```

Before you paste it, search the file for `console`. If a `console` section is there, add only the `url` line to it and drop the extra heading. The server won't start with two `console` sections in one file.

Both addresses under `recipients` will get every alert, and each one will see the other on the message. Write them as bare addresses, since neither `from` nor `recipients` accepts a display name. The `url` value is the address that the alerts link to, so it should be where people open the console on our server. It must use `https` with no path, although plain `http` works for `localhost` or a loopback address.

The password for `mailer` stays out of this file and goes in the server's environment as `CMA_MAIL__PASSWORD`.